After a model upgrade, some skills in an agent's library may no longer be needed by the model, and those should be retired. Anthropic's single-agent-loop-kit handles this in Step 5, Upkeep, by rerunning a test for each skill every time the model is upgraded. No new test is written for the purpose: teams keep the one from step 3 of the kit, the with-and-without test.